One entry in the thread list of a Claude Managed Agents (beta) multiagent session has a null `parent_thread_id`. That entry is neither a subagent nor a data error. It stands for the event stream that a client reads at the session level, on which the coordinator agent's own work appears. The platform treats this stream as a thread, includes it when threads are listed, and calls it the primary thread.